**`cowork-user-files\Projects` in a migrated project (Windows)**

`cowork-user-files\Projects` in a folder path signals a problem in a Claude Desktop project migrated from a cloud provider to Claude Enterprise on Windows. A migrated project can list a folder inside the Claude app's own data folder, and Claude omits it from every session in the project without showing a message. Opening the project and holding the pointer over each folder name under **Context** reveals the path. If it contains this text, add the intended folder under **Context**, move any files into it, and remove the incorrect folder from the project.